Thirty seconds after Claude reports HTTP 502 `injection failed`, a nonprofit's systems administrator opens her logs, sees no sign-in attempt, and wonders whose side the fault is on.

For connections made through Claude Tag's federated agent access, she first allows for log delivery delay before concluding there was no attempt. Two other explanations depend on the connection. For an AWS role, unless the reason says the sign-in was refused, no new event can mean Claude reused credentials from an earlier sign-in. For a Google Cloud identity, no entry can mean Google refused the exchange without logging it.

Otherwise, if her logs show no attempt at the time of the request and the reason doesn't say that the sign-in was refused, Claude's identity token wasn't issued. In that case she contacts Anthropic.